**Internal PIA compared with a regulator submission in the privacy-legal plugin**

The pia-generation skill in Anthropic's claude-for-legal repository (privacy-legal plugin) separates two acts: writing an internal Privacy Impact Assessment (PIA) and giving a data protection impact assessment (DPIA) to a regulator.

**The internal PIA** counts as research and documentation. In the skill's default template it ends with one of four recommendations: APPROVED, APPROVED WITH CONDITIONS, CHANGES REQUIRED or NOT APPROVED. A checklist of pre-launch conditions and a named, dated sign-off follow. The document then moves in three directions. The product team receives concrete conditions with owners and deadlines, the reg-gap-analysis skill tracks the policy update if the PIA found a policy inconsistency, and sign-off goes to the approver named in the plugin's config CLAUDE.md.

**The submission** is what the skill calls the consequential act. The term covers submitting a DPIA to a supervisory authority and also voluntarily disclosing one to a regulator in response to an inquiry. The reason given is that the document becomes part of the supervisory record, and any material omission or error becomes enforcement exposure.

Submission sits behind a gate. Claude is instructed to read `## Who's using this` in the config CLAUDE.md, and if the role is Non-lawyer, to ask whether an attorney has reviewed the document. It must not proceed without an explicit yes. Where no review has happened, the skill generates a 1-page brief for the attorney covering the regime and regulator, why the submission is being made, the risks identified, residual risk after mitigations, flagged uncertainty, and three things to ask before filing. It also points to the professional regulator's referral service, for example a state bar in the US or the SRA/Bar Standards Board in England & Wales.